**Marketplace lists in a managed settings file or OS-level policy**

`strictKnownMarketplaces` (the allowlist of plugin marketplace sources) and `blockedMarketplaces` (the blocklist) can be delivered outside the claude.ai admin console, through a managed settings file, an OS-level policy, or another managed source. Claude Code enforces both lists wherever it reads that policy. claude.ai does not read these files or policies, so lists delivered this way play no part in its checks.